**Our market research agent should get results relevant to one region and skip giant pages. Do I need my own search tool for that in Claude Managed Agents?**

No, the built-in web tools are configurable. In Claude Managed Agents (beta, header `managed-agents-2026-04-01`), the `agent_toolset_20260401` toolset has a `configs` array with per-tool entries. The `web_search` and `web_fetch` entries take more than an on/off switch. They also accept a search location that localizes results, a cap on fetched content, and domain lists that control which sites the tools can reach.

Check your platform first. On Amazon Bedrock, web search and web fetch aren't available in Managed Agents. An agent there can search with AWS's Web Search Tool through Amazon Bedrock AgentCore Gateway.